**Reading, changing or removing one Zoom Events ticket**

Once a ticket exists, the Zoom Events API reaches it through a path that appends the ticket's ID to its event's ticket collection, relative to `https://api.zoom.us/v2`:

```
/zoom_events/events/{eventId}/tickets/{ticketId}
```

The HTTP method decides the outcome. A DELETE request removes the ticket, a PATCH request updates it and a GET request fetches it. In the Events reference bundled with the Zoom plugin in Anthropic's knowledge-work-plugins repository, those calls carry the operation IDs `deleteTicket`, `Updateticket` and `getTicketDetails` respectively.